**Q: Is JSON Schema some new format that was made up for AI tool calling? I ran into it while setting up tools for Claude on Amazon Bedrock and assumed it was specific to language models.**

A: No, it predates that use. JSON Schema has been around for years as a standard way to validate data, and it was not invented for AI tools. Tool use with Claude on Amazon Bedrock borrows the existing standard for a particular job: describing the arguments of your tool function, so that Claude knows what the function expects. In a `get_weather` tool, for instance, the schema is where you state that `location` is a required string. If you have used JSON Schema for data validation before, you are looking at the same standard.